**Q: I'm setting up Claude Code on an Ubuntu machine and want Claude's shell commands sandboxed. Are there system packages I need first?**

Yes, two. On Linux and on WSL2, Claude Code's Bash sandboxing uses the programs bubblewrap and socat. On Debian or Ubuntu, one command installs both:

```bash
sudo apt-get install bubblewrap socat
```

Restart Claude Code once the install finishes. Since you're on Ubuntu, watch for one more thing: AppArmor can stop bubblewrap from starting. So if both packages are installed and the sandbox still won't run, check for that restriction. Bash sandboxing, once it's on, limits where Claude's shell commands can write and which websites and servers they can connect to.